**Q: I bundled an agent in my Claude plugin. It runs in Claude Code, but in chat nothing seems to use it. Did I break something?**

Probably not, since that matches how plugin agents are supported. Agents are optional specialists in a Claude plugin that Claude can hand part of a task to. Cowork and Claude Code run them. Chat skips them, with one exception: a conversation that uses the unified Claude experience. So an agent that works in Claude Code and gets ignored in an ordinary chat conversation is the expected result. To see delegation happen, use Cowork, Claude Code, or a chat conversation with the unified Claude experience.